**I'm an admin. Can I shut off Claude Code's session-to-session messaging for the whole organization, and does that get rid of the socket?**

You can restrict it through managed settings, but the socket remains. Combine deny rules for the sending and listing tools with a refusal of inbound messages:

```json
{
  "permissions": {
    "deny": ["SendMessage", "ListAgents"]
  },
  "crossSessionInbound": "refuse"
}
```

Claude Code continues to bind each session's inbox socket, the local endpoint where other sessions on the machine deliver messages. Every message arriving there is dropped, and Claude receives none of them. Tell your developers about one consequence before rolling this out: Claude uses `SendMessage` for subagents and agent-team teammates as well, so denying it removes that messaging along with cross-session sending.